**Q: I'm new to all this. If our company has an official business term, can Collibra in Claude show me what real data sits behind it?**

Yes, by Collibra's own description. Its plugin listing in the Claude marketplace says the Collibra MCP server can "trace business terms back to their underlying physical data." The MCP server is what connects an AI assistant to the organization's enterprise data intelligence platform. Its tool list includes `get_business_term_data` and `get_measure_data`, whose names refer to business terms and to measures. For finding a term in the first place, the listing says business glossary terms can be discovered and searched using natural language.